Diego, a freelance web developer, had grown used to Claude Code sometimes checking and reviewing its work without being asked. After updating, he finishes a feature and notices that no such check or review starts. He wonders whether something is broken.

The change was deliberate. In Claude Code 2.1.215, Claude stopped running the `/verify` and `/code-review` skills on its own. The release note reads: "Claude no longer runs the `/verify` and `/code-review` skills on its own; invoke them with `/verify` or `/code-review` when you want them".

Both skills remained available, and the decision to run them moved to the user. When Diego wants one, he types its slash command at the prompt:

```
/verify
```

```
/code-review
```

If he types neither, Claude Code 2.1.215 does not start these two skills for him.